# The PermissionDenied hook event in Claude Code

Hooks are handlers, such as shell commands or HTTP endpoints, that Claude Code runs automatically at set points in a session. The `PermissionDenied` event belongs to auto mode, the permission mode (`"permission_mode": "auto"`) in which a classifier evaluates tool calls. It runs when that classifier denies a call. It also runs for denials that carry no verdict, which happen when the classifier's response didn't parse or when a safety check separate from auto mode refused the classifier's own request. Typical uses are logging denials, adjusting configuration, and telling the model that it may retry.

Despite its name, the event doesn't cover every refusal. Three cases skip it: you deny a permission dialog yourself, a `PreToolUse` hook blocks the call, or a `deny` rule matches. Its matcher filters on tool name and accepts the same values as `PreToolUse`.

Besides the common input fields, the handler receives `tool_name`, `tool_input`, `tool_use_id`, and `reason`. A denied MCP tool adds the `mcp_server` object. This excerpt shows the event-specific fields:

```json
{
  "tool_name": "Bash",
  "tool_input": {
    "command": "rm -rf /tmp/build",
    "description": "Clean build directory"
  },
  "tool_use_id": "toolu_01ABC123...",
  "reason": "[Irreversible Local Destruction]"
}
```

The `reason` text shows what kind of denial occurred:

* **Classifier verdict.** In most sessions it is the matched policy or rule in square brackets, such as `[Destructive or Unwanted Actions]`. Other forms exist.
* **No verdict.** The text begins with `Auto mode could not evaluate this action and is blocking it for safety`.
* **Classifier model unavailable, or a server check failed or timed out.** The text is `Classifier unavailable`.